**We're a Console organization. Which role names work when filtering the user list?**

For Console and API organizations, the `roles[]` filter on the Claude API's beta List Users endpoint (`GET /v1/organizations/users`) accepts five values: `user`, `developer`, `billing`, `admin` and `claude_code_user`.

To see developers and Claude Code users in one list, repeat the parameter, since the values are OR'ed together:

```
GET /v1/organizations/users?roles[]=developer&roles[]=claude_code_user
```

Other role names, such as `owner`, `primary_owner`, `membership_admin` and `managed`, belong to the set that Claude Enterprise organizations accept. They are not among the filter values for a Console or API organization. Only `user` appears in both sets.